**Q: Does the in-house setup for the litigation-legal plugin record anything at all about demand letters?**

It records two items. The `/cold-start-interview` skill in Anthropic's claude-for-legal repository treats these as practice-level, so its in-house path captures them once:

1. **Insurance-tender timing:** who you notify and when, before sending.
2. **Materiality threshold for matter creation:** a dollar amount that your team sets. Below it, the plugin's rule is record only, and above it, create a matter.

Everything about the posture of an individual letter, including tone, time limits, marking and signer, is left out of setup. The `/litigation-legal:demand-intake` and `/litigation-legal:demand-draft` skills ask about those per matter.